Priya runs the platform team at a logistics company and is placing an LLM gateway, a proxy that relays model requests, between her developers and Anthropic. She wants to know whether Claude Code will send her proxy a trimmed-down request or the same one Anthropic would see.

Once `ANTHROPIC_BASE_URL` points at her gateway, Claude Code treats it as an Anthropic-format endpoint. It sends the gateway the beta headers and request body fields that it sends to `api.anthropic.com`, so her gateway should expect nearly the full request. The exception is a small set of diagnostics and defaults that Claude Code reserves for direct connections. Fine-grained tool streaming being on by default is one example.

Priya planned to write down exactly which items are missing and build rules around that list. She shouldn't, because the reserved set varies by Claude Code release and its contents aren't something a gateway can depend on.